**What do `start_char_index` and `end_char_index` in a web fetch answer refer to? Offsets in Claude's reply?**

They point into the fetched text document, not the reply. When the web fetch tool has `"citations": {"enabled": true}`, a text block in Claude's answer can include a `citations` array whose entries locate the supporting passage:

```json
{
  "type": "char_location",
  "document_index": 0,
  "document_title": "Article Title",
  "start_char_index": 1234,
  "end_char_index": 1456,
  "cited_text": "Artificial intelligence is poised to revolutionize healthcare delivery..."
}
```

Here the two indexes mark a character range in the document titled "Article Title", and `cited_text` carries the cited passage. Not every text block has citations: a lead-in such as "Based on the article, " can arrive as a separate block with no `citations` array, so check for the field before reading it.